Devon was just made responsible for his bureau's Claude access, and he has spent ten minutes clicking through Claude Desktop looking for a place to manage people. He is in the wrong application. Administration of Claude for Government happens in the web portal, which runs in a browser and is separate from Claude Desktop and the other Claude apps that members use to work with Claude.

To get in, Devon follows these steps:

1. In a browser, go to the agency's Claude for Government address with `/gateway` added at the end.
2. Type his work email and select **Continue**. The agency's usual sign-in page appears.
3. Sign in there.
4. Acknowledge the system-use notification.